The diff review template of the playground skill in anthropics/claude-plugins-official defines four controls for its interactive diff viewer. For line commenting, clicking any diff line opens a textarea below that line. The comment indicator is a badge on commented lines that shows which ones have feedback. Save/Cancel buttons in the comment box persist or discard a comment. The copy prompt control is a button in the prompt panel that copies all comments to the clipboard.